Agreement rate, time-to-first-response and escalation rate are the numbers to follow over time when judging Claude's on-call playbooks, alongside grades from replaying past incidents that were held out. A substantial edit to a playbook calls for running that replay again. Individual incidents get their own check: evidence links on each diagnosis, cross-examination by a human, and whether metrics are back at baseline within the hour. Both levels are described in `eval/replay.md`, part of Anthropic's On-Call Kit.